**Seeing which tools a helper agent called**

An auction house's cataloguing assistant gave a vase the wrong date. The developer scrolls through the session's event log, sees the coordinator assign the vase to a helper and the helper's report come back, and finds no trace of the lookups in between.

Nothing was lost. In Claude Managed Agents (beta), the session-level stream is the primary thread, and it carries the coordinator's trace plus a condensed view of its subagents: thread status transitions and cross-thread messages, not every subagent tool call. Each subagent works in a thread of its own, and two per-thread endpoints expose that detail:

```
GET /v1/sessions/{sid}/threads/{tid}/events
GET /v1/sessions/{sid}/threads/{tid}/stream
```

The first lists the thread's events, which suits examining the finished vase job. The second streams them, which suits watching the helper handle the next lot. Here `{sid}` is the session id and `{tid}` is the helper's thread id.